`claude plugin validate` reports both malformed JSON and absent required fields in a Claude Code plugin marketplace, the directory that holds `.claude-plugin/marketplace.json`. A JSON syntax error appears in this form:

```text
json: Invalid JSON syntax: <reason>
```

A missing required field produces a message such as this one:

```text
owner: Invalid input
```

The `marketplace.json` file requires a `name`, an `owner`, and a `plugins` array.